**Q: A colleague said DataHub Skills ships four agents in addition to its skills and commands. True?**

Yes, the DataHub Skills plugin's listing in the Claude marketplace includes four agents. `comment-resolution-checker` verifies whether a PR author has genuinely addressed previous review comments before re-review. `connector-researcher` researches source systems for DataHub connector development. `connector-validator` runs provided validation scripts, analyzes their output and reports results for connector verification steps. `metadata-searcher` executes DataHub search, browse and lineage operations, retrieves entity metadata and returns structured results.